A developer who wants to call Claude from a JavaScript or TypeScript application can use Anthropic's own client library for the Claude API. The supported TypeScript versions start at 5.0, so a codebase on an older compiler falls outside the supported range. The package to install is `@anthropic-ai/sdk`, known as the Anthropic TypeScript SDK, and running `npm install @anthropic-ai/sdk` fetches it.